**Writing onboarding docs: which `ant auth` commands matter for non-CLI clients?**

*New hires sign in with `ant auth login`, then call the Claude API from `curl` and other HTTP tools. Beyond login, what should my cheat sheet list?*

List two subcommands of the `ant` CLI:

```bash
ant auth print-credentials --access-token
ant auth status
```

The first supplies the credential. It prints the active profile's access token, refreshing it beforehand if it is expired or near expiry, and the HTTP client sends that token in the `Authorization` header as a bearer token. The second is the check: it reports the organization and workspace of the login and warns when an environment variable is overriding it. Add two notes for readers: `x-api-key` is only for API keys, and CI uses Workload Identity Federation.